**Q: I saw something called Studytote in the Claude plugin marketplace. What is it, and is it for kids?**

Studytote is a plugin listed in the Claude plugin marketplace on claude.com, and it is not aimed at kids. Its listing says it is for university and adult learners aged 18+. According to that listing, Studytote covers homework, assignments and exams from a learner's own courses, and it also offers flashcards, quizzes, exam prep and study plans. The emphasis on "your own courses" means it is built around the material a student is actually enrolled in. To install it, the listing has an "Add to Claude" button.